Priya deployed a configuration file with a list of environment variables to a test workstation at her agency. The file is in place, but she cannot tell whether the coding tool actually picked the variables up.

Claude Code's `claude doctor` command shows this for Claude for Government, where Claude Code is in early access. The variables live in the `env` block of the managed settings, which includes `"CLAUDE_CODE_DISABLE_NONESSENTIAL_TRAFFIC": "1"`. Before signing in, Priya runs this in a terminal as an ordinary user:

```text
claude doctor
```

On the standard installer or an npm install, the output should report auto-updates as disabled by `CLAUDE_CODE_DISABLE_NONESSENTIAL_TRAFFIC`. That line shows that the `env` block reached Claude Code. Homebrew, WinGet, and Linux package installs behave differently: they report updates as managed by the package manager instead, so Priya should not expect the same line on those.